A research agent at a market-analysis company worked well in staging, where its container could reach anything on the internet. Before launch, Hana, the platform lead, wants to limit which sites it can contact, keep a record of its outgoing requests, and stop pasting keys into the container.

For production deployments of the Claude Agent SDK, the recommended arrangement is an egress proxy, a server that outbound traffic passes through on its way out of the container. It covers her three goals. It enforces domain allowlists, so only approved destinations are reachable. It injects credentials into outgoing requests. It logs those requests. Hana routes the container's outbound traffic through the proxy and allowlists what the agent needs: `api.anthropic.com` (or the regional endpoint on Amazon Bedrock or Google Cloud's Agent Platform), along with any MCP servers and external tool endpoints the agent uses.